**Applying the file-copying setting to each Kubernetes environment**

Once `sandbox.files.enabled` is `true` in a sandbox values file, the change still has to be rolled out to the cluster that runs sandboxes for self-hosted Claude Managed Agents. For this preview Files API feature, every environment gets its own upgrade of the sandbox chart at `kubernetes/chart` in the release archive:

```bash
helm upgrade cma kubernetes/chart --namespace cma -f cma-values.yaml --wait
```

Here `cma` is both the release name and the namespace, and `cma-values.yaml` is the values file. Substitute the environment's own, and include its `--set` options if it has any.